The sole developer at a small translation agency has an agent that picks up each client's preferred terminology. He wants to take a copy of what it has learned and manage that material from his own scripts, and he dislikes the idea of knowledge he cannot get at.

Memory in Claude Managed Agents, which Anthropic released in public beta, answers this through its storage format. Memories are stored as files. Because they are files, developers can export them, manage them independently via the API, and keep full control over what agents retain. The developer could therefore export the terminology his agent saved and handle it programmatically through the API. Anthropic describes these memories as portable, and all changes to them are tracked in a detailed audit log.